A developer at a tutoring company saves each session by writing out whatever the TypeScript Agent SDK stream yields. The student's own turns are what he lacks, so he keeps a second list in his app and splices the two together afterwards.

He can ask for user turns to be replayed on the stream itself. Setting the `extraArgs` option to `{ "replay-user-messages": null }` delivers them as `SDKUserMessageReplay` messages, which are user messages flagged with `isReplay: true`.

```typescript
import { query } from "@anthropic-ai/claude-agent-sdk";

for await (const message of query({
  prompt: "Explain long division",
  options: { extraArgs: { "replay-user-messages": null } },
})) {
  console.log(message);
}
```

Replays include the messages that his app sends without `isSynthetic: true`. They also include turns whose `origin` kind is `peer` or `channel`, so his saving code should not assume that every replay is something the app sent.